**Confirming that a write to Linear worked**

After changing data in Linear, a client should look at one field in the response every time: `success`. That advice comes from the linear-api skill, part of the Linear plugin in claude-tag-plugins. The field sits next to `lastSyncId` and the returned object in the payload, and the values being written are sent in an `input` object. This request and response shape is how mutations work in the Linear GraphQL API.

```
{ success, lastSyncId, <object> }
```